**`repository_owner_id` and `sub` as `groups_claim` values**

`repository_owner_id` and `sub` are claims suited to `groups_claim` when a self-hosted Claude Managed Agents server uses a provider that has one issuer URL for all its customers. `repository_owner_id` is an example for GitHub Actions. `sub` is the one to use for Google, whose tokens contain no groups.

```yaml
# GitHub Actions
groups_claim: repository_owner_id
```

```yaml
# Google
groups_claim: sub
```

Avoid `email`: a personal account can have a company address.